A retail chain's developer has written screening rules for employee prompts to Claude but fears that false positives will lock out store planners on day one. His workaround is replaying invented prompts, which look little like what staff actually send.

Shadow mode in Inference hooks fits this need. Inference hooks, available only to Claude Enterprise organizations, hold requests until your AI security server returns allow or deny. In shadow mode the hook runs against live traffic: the server receives whatever you chose to check and answers exactly as it would when enforcing. A deny blocks nothing, though. The request goes on to the model even if the server denies it or can't be reached.

The developer can study those verdicts, tune the policy on the chain's real traffic, and then enforce. Setup takes **Mode** set to **Shadow mode** and **Enforce verdicts** turned on.